**Right now a cron job checks all my Claude Managed Agents sessions on a timer. It feels wasteful. Is there a push option?**

There is: webhooks. Sessions in Claude Managed Agents are long-running interactions, and a webhook subscription makes the platform notify your application when a major state change happens, so the timer-driven checks can go. A session going idle, reaching its budget or terminating are examples of what gets reported.

Webhooks sit alongside the session's SSE (server-sent events) event stream and don't replace it. Most real-time interaction with a session still happens over that stream, while webhooks cover the big transitions. The feature is in beta on the Claude API and Claude Platform on AWS, under the `managed-agents-2026-04-01` beta header.